**Q: Does `max` effort mean unlimited output? And will it work on Claude Opus 4.5?**

No to both. `max` is the top level of Claude's effort parameter, which controls token spending on a response. It removes every constraint on that spending except one: the output token limit still applies. The level is meant for tasks that need the deepest possible reasoning and the most thorough analysis. Availability is limited to Claude 4.7 and later models and three others, namely Claude Mythos Preview, Claude Opus 4.6 and Claude Sonnet 4.6. Claude Opus 4.5 (`claude-opus-4-5-20251101`) supports the effort parameter but isn't in that set, so `max` isn't an option there.